Nothing has been charged to customers of a patent-search summarizer since its billing identity was archived, and the on-call engineer needs the steps in order. That identity was the operator service account for Linked billing (Claude API, beta). After agreeing on a time with each customer:

1. Unlink every linked customer in the Claude Console. The unlink endpoint can't do it, because it needs the archived account.
2. Create another service account and its federation rule. It must be a member of the app's default workspace.
3. On the app's **Client authentication** tab, click **Change** under **Operator service account**, select the new account, and click **Change service account**.
4. Authenticate the back end as the new account and wait a few minutes.
5. Have each customer link again with their existing user profile, and store the new connection ID and OAuth tokens.

If the default workspace is archived too, contact Anthropic support.